**My sessions get really long, and I'd love to see what hopping to another model will cost me before it actually happens. Is there any way to get that in Claude Code?**

A PreModelSwitch hook can do this. Claude Code v2.1.251 or later runs it just before applying a model switch that you or a client asked for, and its JSON input carries five fields describing the cost of re-sending the conversation to the new model:

- `context_tokens`: how many tokens the next request re-sends as its prompt
- `prompt_cache_warm`: whether the current model's prompt cache is probably still warm
- `cache_ttl`: the cache lifetime, `"5m"` or `"1h"`
- `estimated_cache_write_usd`: the estimated cost of caching that context on the new model
- `pricing`: which rate the estimate uses

Your hook can display the figure before anything changes.